**Empty strings, display names and gateways in a Claude Code model switch**

Behind a gateway, with a custom `ANTHROPIC_BASE_URL`, or on a provider other than the Anthropic API, an empty string is the sole value that Claude Code refuses as an unrecognized model. The net is slightly wider for a switch made through the Agent SDK or an app on the Anthropic API: a string that can't be a model ID, such as a display name, is refused as well. The refusal is the "is not a recognized model id" error. Separately, the unrecognized-model diagnostic line can still be written at request time, whichever provider is in use.